Request number two of a Claude Messages API tool loop keeps `model`, `max_tokens`, `tools` and the user's original message as they were in request one. Two messages are added at the end: an `assistant` message holding the first response's `content` (its `thinking` and `tool_use` blocks), then a `user` message holding the tool's result.

```json
{
  "model": "claude-opus-5-6",
  "max_tokens": 4096,
  "tools": [
    {
      "name": "get_weather",
      "description": "Get the weather forecast for a city.",
      "input_schema": {
        "type": "object",
        "properties": { "city": { "type": "string" } },
        "required": ["city"]
      }
    }
  ],
  "messages": [
    { "role": "user", "content": "What should I pack for Lands End today?" },
    {
      "role": "assistant",
      "content": [
        { "type": "thinking", "thinking": "", "signature": "EosnCkYICxIMMb3L" },
        {
          "type": "tool_use",
          "id": "toolu_01T1x1fJ34qAmk2tNTrN7Up6",
          "name": "get_weather",
          "input": { "city": "San Francisco" }
        }
      ]
    },
    {
      "role": "user",
      "content": [
        {
          "type": "tool_result",
          "tool_use_id": "toolu_01T1x1fJ34qAmk2tNTrN7Up6",
          "content": "Morning fog, then sun. High of 64°F, wind 15 mph."
        }
      ]
    }
  ]
}
```